**Every verb needs a tool, every connection a credential**

Read a Claude Managed Agents job description clause by clause and ask what carries out each verb. "Open a PR" maps to the GitHub MCP server, not just the repo mount. "Look it up online" maps to `web_search` or `web_fetch` with `enabled: true`. Then confirm that each MCP server and each repo mount has its credential. A config that fails either test is under-resourced.